**Service account key**

A service account key is a Claude API key that acts as a service account instead of as a person. The Claude Console introduced it on August 27, 2026. Requests made with the key carry the permissions of the service account behind it. Archiving that service account ends the key's use: from then on, the key no longer works.